People in a Slack thread can now see who halted Claude's response: pressing Stop leaves a brief line with that person's name and a note to mention @Claude to pick up again. Asking Claude in a thread for the list of routines returns, by default, only the scheduled tasks of that thread rather than the whole channel's. The Claude Code 2.1.281 changelog files both changes under Claude Tag.